**What happens on the Claude API if I set a cache breakpoint late in my prompt, but only a shorter opening portion was cached by earlier requests?**

The API reads from that earlier cached portion for you. Prompt caching lets you cache and reuse prompt content, and a prefix is the opening stretch of a prompt. Anthropic updated the feature on January 15, 2025 so that setting a cache breakpoint automatically reads from your longest previously cached prefix. When several cached prefixes of different lengths exist, the longest one gets used.

Asynchronous jobs got a related change five days earlier. On January 10, 2025, Anthropic optimized prompt caching support in the Message Batches API to improve the cache hit rate.